C# code that should react to Claude's events during an automated tool loop works with a sequence of sequences: each API call becomes an inner stream, and an outer async sequence delivers those streams in turn. Nested `await foreach` statements read both levels. With the beta tool runner in the Claude C# SDK, built through `client.Beta.Messages.ToolRunner(new MessageCreateParams {...}, [calculateSumTool])`, the method that produces this structure is `Streaming()`.

```csharp
await foreach (var stream in runner.Streaming())
{
    await foreach (var streamEvent in stream)
    {
        // process one event
    }
    Console.WriteLine();
}
```